**Our accountants use Claude on the web, and our `send_invoices` tool takes about 10 minutes. We added progress notifications, which I understood would fix timeouts, but it still dies. What gives?**

Progress notifications solve the timeout in Claude Code, not in the Claude app. On the web and desktop, the Claude app limits a tool call to a remote MCP server to four minutes in total. Because the limit applies to the whole call and not to the gap between updates, progress updates aren't enough to keep a 10-minute call running.

Change `send_invoices` to do its work over several shorter calls. Have it return a result before four minutes are up, tell Claude in that result what's left, and skip the invoices already sent when Claude calls it again.